Missing accounts and wrong mappings are best caught before TRES Finance data is synced to an enterprise resource planning (ERP) system. For that job, the tres-report-advisor skill in the TRES Finance plugin for Claude Code says to always review the ERP Pre-Sync report first. A reviewer uses it to test rules ahead of the sync, check debits and credits, spot misconfigured transactions, and find transactions not covered by chart-of-accounts (COA) rules. Its API type is `PRE_SYNC_JOURNAL`.